A solo maintainer of an open-source spreadsheet library wants a Claude agent to search code, edit files and run tests on a spare Linux box, without writing any glue program. For a self-hosted Managed Agents (beta) environment, the `ant` CLI ships a ready-made worker. Its built-in toolset is `bash`, `read`, `write`, `edit`, `glob` and `grep`, which covers the whole job.

With `ant` installed and an environment key generated in the Console on the environment page, two commands start it:

```sh
export ANTHROPIC_ENVIRONMENT_KEY=sk-ant-oat01-...
ant beta:worker poll --environment-id env_... --workdir /workspace
```

The toolset is fixed at those six tools. Should the maintainer later want a custom tool, say one that posts benchmark results, the CLI cannot serve it. Custom tools call for the SDK worker path, where `AgentToolContext` and `tool_runner()` let tools be added or replaced.